An app created with Install as app, a beta Claude Desktop feature, is still the original artifact, displayed in a window of its own. When the user or another editor changes the artifact, the app changes too. Opening it requires being online and signed in to Claude Desktop. The app can use Claude and the user's connectors in the same way the artifact does. Building the app counts toward the plan's usage limits, and so does every request that the app makes to Claude.